Baseline cost per task is the starting figure that Step 0 of `/claude-api cost-optimize` establishes for a Claude API project. Two qualities govern how it is obtained: it must be honest, and it should be the cheapest such number to get. That produces an order. History comes first because it is free, using usage and cost reports or the application's logged `usage` objects. A baseline run comes second because it spends real API money and needs the user's approval.